**An error or a declined prompt can end a watch**

Declining a permission prompt, or a turn that ends in an error, can leave Claude without a next check-in, the term for its work on a pull request. The Claude Code watch started by `/ship` or `/steward` then ends. To restart, type the command in the `Stopped watching` line, after repairing the error above it if you see `Fix that first`. The wording depends on the version: `no next check-in was set` before v2.1.331, `the watch stalled` before v2.1.339, and otherwise `the watch had no next check-in set` or `Claude's last turn`.